# Thinking and effort in Claude API agents

An agent built on the Claude API runs in a loop: Claude emits a tool call, the developer's code executes it, and the result goes back to Claude. Two request parameters shape how much work Claude puts into that loop.

The first is adaptive thinking, which is enabled like this:

```
thinking: {type: "adaptive"}
```

Adaptive thinking is the choice when you want Claude to control when it thinks and how much. Claude determines the depth of its thinking for each request, so the developer has no token budget to tune. The mode also affects where thinking happens in a run with several tools, because Claude automatically interleaves thinking between tool calls.

The second is effort, which lives inside `output_config`:

```
output_config: {effort: "medium"}
```

Effort adjusts the tradeoff between thoroughness and token efficiency. Its effects are visible in an agent's transcript. At a lower setting, expect fewer tool calls that each consolidate more work, less preamble, and terser confirmations. The value `medium` is often a favorable balance between the two goals, and `max` is the value for work where correctness matters more than cost.

The parameters answer different questions. Adaptive thinking hands Claude the decision about the timing and depth of thinking, while effort lets the developer state how thoroughness should be weighed against token use.